The QuickDesign skill has retired chains that combine text-to-speech (TTS), voice cloning and lipsync. Its UGC video pipeline, the method for talking-avatar promo videos built from Seedance 2.0 reference-to-video segments, tells Claude not to propose any such chain and to use `audio_urls` instead. That audio reference is supplied on the QuickDesign CLI with the `--reference-audio` flag:

```bash
--reference-audio <seg1-audio.mp3>
```